**New to the Claude Code extension in VS Code. Where do my old conversations go, and how do I get back to one?**

There are two places to look. The extension adds a sessions list, which shows both past and currently running conversations for whichever folder you have open in VS Code. Click the Claude icon in the Activity Bar to bring that list up. The other route is the **Session history** button, which is there to help you find a past conversation. The conversation itself is displayed in the chat panel, the second main piece the extension adds, and that panel appears either in an editor tab or in a sidebar.